**`uv run mcp_client.py`**

`uv run mcp_client.py` runs the client file of the example Model Context Protocol (MCP) project in the Claude Academy course on Claude with Google Cloud's Vertex AI. The file includes a testing harness, code that connects to the MCP server and runs commands against it. When the harness calls `list_tools()` and prints the result, the output should be the server's available tools with their descriptions and input schemas. The example server's tools, such as `read_doc_contents` and `edit_document`, should appear.

```
uv run mcp_client.py
```